`/login` in Claude Code makes the in-app Google, Workforce Identity, or Entra ID sign-in to the organization's cloud provider. Where the Enterprise Admin Console has Claude Code sign developers in this way, the account of a scheduled or CI job needs that in-app sign-in too, so run `/login` there. The in-app sign-in stays if `claude auth login` signs the same Claude account in to the organization again before the organization sign-in ends. Once the organization sign-in has ended, run `/login` again.